**Q: How many open source vulnerabilities has Anthropic reported, and how many got fixed?**

As of May 22, 2026, Anthropic had disclosed 1,596 vulnerabilities found through its own scanning of open source software. To Anthropic's knowledge, 97 of those had been patched. Both figures come from Anthropic's guide "Using LLMs to secure source code," published on May 27, 2026, and the patched count reflects only the fixes Anthropic knew about. Anthropic offered the gap between 1,596 disclosed and 97 patched as an indication of its main point in that guide: discovering vulnerabilities had become straightforward to parallelize, and the bottleneck had moved to the later work of verifying, triaging and patching them.